A client relations associate has finished analyzing a portfolio with Claude and wants something people can click through in the review, instead of a long block of chat text. The fit is an interactive artifact, a deliverable that Claude generates and that serves here as a dashboard. In Claude's three-phase financial workflow (Retrieve, Analyze, Create), this request belongs to the Create phase, after the data has been pulled and analyzed. She opens the prompt with these words and then lists the views she wants:

```
Create an interactive artifact showing: portfolio summary with weighted returns for each period and performance versus benchmark, ...
```

The resulting dashboard is suitable for internal review or client reporting. Other Create-phase outputs include a Word investment memo and a PowerPoint presentation.